On the shared host where a community theater runs its PHP box-office site, setting environment variables is awkward, so settings live in a config file. The theater's Ruby newsletter job runs in a container where variables are easy. Both call Claude Platform on AWS, Anthropic's service reached through AWS, which requires an AWS region and a workspace ID (the value that routes requests to a Claude workspace).

The Ruby and PHP clients accept either style. With arguments:

```ruby
Anthropic::AWSClient.new(aws_region: "...", workspace_id: "...")
```

```php
new Anthropic\Aws\Client(awsRegion: '...', workspaceId: '...')
```

With `AWS_REGION` and `ANTHROPIC_AWS_WORKSPACE_ID` in the environment, no arguments are needed:

```ruby
Anthropic::AWSClient.new
```

```php
new Anthropic\Aws\Client()
```

The box-office site passes arguments from its config file, and the newsletter job uses the empty form. Argument names differ: `aws_region` and `workspace_id` in Ruby, `awsRegion` and `workspaceId` in PHP. Neither value has a default fallback.